**A trusted certificate that Claude Code refuses**

A root or intermediate certificate can be trusted and still be turned away by Claude Code. That happens if the certificate lacks the marking of a certificate authority, or if it is restricted to some other use. Reissuing it and deleting any old copies resolves the problem. The cause is a breaking change to TLS that shipped in Claude Code 2.1.347, dated December 14, 2026.